Two questions about data have short answers for anyone calling Claude through the Anthropic-run offering on Google Cloud. Is everything processed within Google Cloud? No, because certain supporting services, Anthropic's trust and safety systems among them, handle data outside it. Which company acts as data processor? Anthropic does, for Claude Models on Google Cloud (Anthropic managed).